Usage and Cost Analytics API reports cover a whole Claude Platform organization, and their figures include Claude Code and Console use. An API key shared across projects blends those projects' traffic, which makes per-project reads unattributable. Check that the measured footprint plausibly matches the project's code, with the same models and a believable order of magnitude. Optimization effort should follow that project's spend, not the organization-wide blend.